The Azure-hosted deployment of Microsoft Foundry, Microsoft Foundry (hosted on Azure), lists seven models for on-demand compaction: Claude Opus 5.5, Claude Opus 5, Claude Opus 4.8, Claude Sonnet 5.6, Claude Sonnet 5.5, Claude Sonnet 5 and Claude Haiku 5.5. The feature is in beta there and is used through the Messages API. A compaction request carries the `compaction` parameter, and its response is a summary of the conversation so far instead of a normal reply.